**Checking which clouds can continue a paused turn**

An insurance-claims summarizer runs on several clouds, and its Amazon Bedrock deployment calls the Converse API. The team wants long answers to continue after a pause on every deployment, and needs to know where that works.

The feature they want is Resumable Messages, which lets a paused turn be resumed with a token. It is in beta on each of these platforms:

- Claude API
- Claude Platform on AWS
- Claude Models on Google Cloud, both Anthropic managed and Google managed
- Microsoft Foundry
- Amazon Bedrock, including bedrock-runtime

Bedrock has two restrictions. Resumable Messages is not available in AWS GovCloud. On bedrock-runtime, it works through InvokeModel only, and Converse does not support it. The team therefore has to move its bedrock-runtime calls from Converse to InvokeModel before enabling the feature, and any deployment in AWS GovCloud has to do without it.